**`evaluated_permission` doesn't record your approval**

`evaluated_permission` on a Claude Managed Agents (beta) tool call keeps the value `ask` even after you have approved the call. It therefore can't tell a reconnecting client whether confirmation is still owed. The evidence is in the session's events: look there for a `user.tool_confirmation` you already sent for that call, and send one only if none exists. Java and PHP name the field `evaluatedPermission`; C# and Go name it `EvaluatedPermission`.